**Won't a long conversation on a touchy topic waste a declined attempt on every single turn once Claude starts falling back?**

Not necessarily, because of a behavior called sticky routing. After server-side fallback has moved a refused request to a fallback model, later requests in the same conversation can bypass the model you requested and go directly to the fallback model. This lasts about 1 hour. The point is to avoid an attempt that would probably be declined again.

Since follow-up turns can be routed this way, check `model` in each response to see which model answered. Server-side fallback is a beta on the Claude Messages API, so keep sending `fallbacks` and the `server-side-fallback-2026-07-01` beta on the later requests of the conversation.